**npm package and import for Zoom Meeting SDK Web Client View?**

The package is `@zoom/meetingsdk`. Client View is the full-page Zoom meeting interface in the Zoom Meeting SDK for Web, and the Client View skill in the partner-built Zoom plugin (anthropics/knowledge-work-plugins) installs it with this command:

```bash
npm install @zoom/meetingsdk --save
```

After installing, bring in `ZoomMtg` as a named import:

```javascript
import { ZoomMtg } from '@zoom/meetingsdk';
```

`ZoomMtg` is the global singleton that Client View uses, so calls such as `ZoomMtg.init()` and `ZoomMtg.join()` are made on the object you just imported. Loading scripts from the Zoom CDN is the other installation route.